**Q: I figured Claude Haiku 5.5 charges one flat rate whatever the prompt size. What does breaking the cache cost on a very long chat?**

The rate isn't flat: Claude Haiku 5.5 requests over 100,000 prompt tokens are billed at its long context prices. Anthropic's October 2026 Messages API test crossed that line with a cached conversation of about 101,000 tokens, using the 5-minute cache, no tools, and adaptive thinking. On the prompt side of one request, editing the system prompt cost $0.063 USD, since all 101,000 tokens were rewritten. Changing top-level effort to `high` cost $0.052 USD and rewrote 81,000 tokens. A request that read the conversation from the cache cost $0.005 USD.